# Worked example: an LLM gateway on a GCC High tenant

An administrator is deploying Claude Desktop on 3P with LLM gateway single sign-on. The organization's Microsoft Entra tenant is GCC High, and the first plan is to set `inferenceGatewayOidcAuthFlow` to `broker` so that the operating system's Microsoft sign-in component (the OS identity broker) handles sign-in.

**Why the plan fails.** Claude Desktop asks the broker to sign in at `login.microsoftonline.com`, while GCC High and DoD tenants sign in at `login.microsoftonline.us`. Brokered sign-in for the gateway, Microsoft Foundry, Amazon Bedrock, Workforce Identity, and managed MCP servers therefore works only with commercial and Microsoft 365 GCC tenants.

**The working setup** uses the system browser:

1. In `inferenceGatewayOidc`, set the `issuer` to `https://login.microsoftonline.us/TENANT_ID/v2.0`.
2. Set `inferenceGatewayOidcAuthFlow` to `browser`, or leave the key unset.
3. Register the redirect URI `http://127.0.0.1/callback`.

Amazon Bedrock and Workforce Identity follow the same steps with their own keys:

| Feature | Key that holds `issuer` | Flow key |
| - | - | - |
| Gateway | `inferenceGatewayOidc` | `inferenceGatewayOidcAuthFlow` |
| Amazon Bedrock | `inferenceIdpOidc` | `inferenceIdpAuthFlow` |
| Workforce Identity | `inferenceVertexWorkforceOidc` | `inferenceVertexWorkforceAuthFlow` |

If a Conditional Access policy in the tenant requires a compliant or managed device, this browser sign-in passes only when the browser is integrated with device identity.

**Two features behave differently.** Had the provider been Microsoft Foundry, switching flows wouldn't have helped: its device-code and browser flows also use `login.microsoftonline.com`. The local Microsoft 365 connector is free of the limit, since its `azureCloud` setting selects the host where it signs in.